Lena manages costs for a small agency whose research agent sometimes runs for a long time. Her workaround is a script that watches spending and stops runs by hand-written rules.

A Managed Agents session in the Claude API (beta) can carry its own limit. The optional `budget` parameter of `POST /v1/sessions` sets an enforced spend ceiling for the session. The amount is in cents, so "500" means $5, not $500. Leaving `budget` out creates an uncapped session.

One condition can block the request. Every model that the session can run must have a public list price, and that includes the agent's own model and the model of each agent it can call. If any of them lacks one, the request is rejected with reason `model_not_budgetable`. On seeing that reason, Lena should check the callable agents as well as the main one.